**What breaks if you delete it: a C# history takeover, piece by piece**

The beta tool runner in the Claude C# SDK normally runs tools and records each tool-call turn. The loop below takes over that job to add an instruction after the tool result.

```csharp
var runner = client.Beta.Messages.ToolRunner(
    new MessageCreateParams
    {
        Model = Model.ClaudeOpus5_6,
        MaxTokens = 1024,
        Messages = [new BetaUserMessageParam { Content = "What's the weather in Austin?" }],
    },
    [getWeatherTool],
    maxIterations: 10
);

await foreach (var message in runner)
{
    var toolUseBlock = message
        .Content.Select(block => block.TryPickToolUse(out var toolUse) ? toolUse : null)
        .FirstOrDefault(toolUse => toolUse is not null);

    if (message.StopReason != "tool_use" || toolUseBlock is null)
    {
        continue;
    }

    var toolResult = new BetaToolResultBlockParam(toolUseBlock.ID)
    {
        Content = await getWeatherTool.ExecuteAsync(toolUseBlock, default),
    };

    runner.PushMessages(
        new BetaAssistantMessageParam
        {
            Content = new BetaMessageContentParam(
                JsonSerializer.SerializeToElement(
                    message.Content.Select(block => block.Json).ToArray()
                )
            ),
        },
        new BetaUserMessageParam { Content = new List<BetaContentBlockParam> { toolResult } },
        new BetaUserMessageParam { Content = "Answer in one sentence." }
    );
}
```

**The guard with `continue`.** It leaves state alone on turns that have no tool call to run, so the loop ends normally. Removing it does not buy extra turns. The C# runner exits after any stop reason other than `tool_use`, `pause_turn`, or `compaction`, modified or not, and state should change only on `tool_use`.

**The `ExecuteAsync` call.** Without it the tool never runs. Once `PushMessages()` or `SetParams()` flags state as modified, the runner does not execute that turn's tool calls.

**The first two pushed messages.** The same flag suppresses the automatic append. With the assistant message and tool result missing, the conversation makes no forward progress.

**The third pushed message.** This is the follow-up, placed after the assistant turn and the tool result, and it is the reason for taking over here.

**`maxIterations: 10`.** The third constructor argument, after the parameters and tool list, bounds the loop.